**Resumable Messages: terms of the beta**

Resumable Messages is a beta feature of Claude Platform that allows a request to pause, streamed or not. As a beta, it is provided under the customer's agreement with Anthropic, such as the Commercial Terms of Service (https://www.anthropic.com/legal/commercial-terms), and under the Beta Services section of the Service Specific Terms (https://www.anthropic.com/legal/service-specific-terms). The Commercial Terms of Service are one example of such an agreement.